To get a Claude Code plugin working somewhere that has no built-in plugin browser, use the route that environment provides. Inside a JetBrains IDE, Claude Code is running in the IDE's terminal, which means the terminal procedure with `/plugin` applies, because that is how the JetBrains plugin hosts Claude Code. If you are working with the Agent SDK, plugins are loaded by way of the plugin option that the SDK offers.